**Briefing: Access Control in the Trussi AI Plugin**

*Subject:* How Trussi AI, the Claude marketplace plugin for the Trussi roofing CRM, limits what Claude can see and do. The security points below are claims made in the plugin's listing.

*Sign-in.* The listing says users authenticate through OAuth 2.0 with PKCE (Proof Key for Code Exchange), and that Claude only sees data the user's account already allows.

*Per-request checks.* Every request is described as account-scoped and capability-checked, "exactly like the Trussi app."

*Separate scopes.* A scope is a category of access granted at connection time. Trussi AI treats read and write as two distinct scopes, and the user approves them when connecting.

*Role and branch.* According to the listing, data is scoped automatically by role and by branch. Reps, production staff and owners each see the data that is right for them.

*What can be changed.* Four kinds of action are available, each performed within the user's permissions:

- adding comments
- creating calendar events
- creating quotes
- moving projects through the pipeline

Three tools in the plugin's tool list begin with "create":

```
trussi_create_calendar_event
trussi_create_comment
trussi_create_quote
```

The rest of the listed tools begin with "get" or "list." An administrator deciding how to roll out Trussi AI therefore has several stated layers to consider: the OAuth sign-in, the account and capability check on each request, the read and write scopes approved at connection, and the automatic role and branch scoping.